**Why an SDK MCP server may not connect under a Chrome policy**

An organization can have a policy that denies Claude in Chrome, and from version 0.3.321 of the Claude Agent SDK for TypeScript that policy also reaches one SDK MCP (Model Context Protocol) server. Where the denial applies, that server stays unconnected. The server affected is identified by its name: it is the one called `claude-in-chrome`.